Kwame manages the AI platform at a media company, where different teams set their own rules for how much their agents may consume from language models. He wants a consistent set of rules, but he has no budget to replace the systems that are already in place.

The Govern feature of the MuleSoft MCP (Model Context Protocol) server fits both conditions. According to the MuleSoft listing in the Claude marketplace, Govern applies and enforces policies across an organization's full landscape, "for the infrastructure you already run." The listing gives three examples of what those policies include: PII (personally identifiable information) detection, semantic routing and token controls. Token controls are the example closest to Kwame's concern. He can add the MuleSoft plugin from its marketplace page with "Add to Claude".